No secret comes back when you create a Claude Tag Bundle credential with the beta Claude Tag API for Claude Enterprise organizations. A `bearer` credential shows only its type and header names:

```json
"auth": {
  "type": "bearer",
  "headers": [{ "name": "Authorization" }]
}
```

Alongside `auth`, the response has `bundle_id`, `display_name`, `allowed_hosts`, `path_prefixes`, `read_only`, `last_used_at`, `created_at` and `updated_at`, plus an `apc_`-prefixed `id` that subsequent requests require. The object's `type` is `bundle_credential`.